**A risk in sharing the single sign-on server**

Suppose the authorization server that handles single sign-on for a self-hosted Claude Managed Agents deployment also issues agents' access tokens in exchange for workload authorization grants. A careless audience in an agent's token would then let an MCP server call the deployment's own API. The administrator prevents this by obtaining a set of values and excluding them from agents' tokens: the `audiences` in the deployment's `auth.issuers` entry.